Controller Hannah loses most of an afternoon each quarter to formatting tables, building charts and laying out slides, and she asks a colleague who codes whether any of it can be automated. Claude's Excel, PowerPoint and PDF Skills are built for creating such files from a written description.

According to the Claude Cookbook notebook "Claude Skills for financial applications" (October 15, 2025), Skills simplify financial document creation enough that work which would take hours manually takes minutes. As one example, the notebook expects its pipeline of an Excel analysis, a three-slide PowerPoint summary and a PDF report to finish in 2-3 minutes using `claude-sonnet-5-5`.

Her colleague needs Python, Anthropic SDK 2.0.0 or later and an Anthropic API key. He writes one prompt per document and selects the Skill `xlsx`, `pptx` or `pdf`. The notebook suggests experimenting with complexity to understand generation times.